**Continue or begin anew: choosing how the second model handles a refused turn**

Once Claude refuses and supplies a resumption token, the developer picks one of two outcomes on another model. For a continuation, the request's conversation must end with every complete block that the turn produced, counting those in the refused response. For a fresh start, it carries none of them. When the refusal came before any block finished, a fresh start is what happens. In Resumable Messages, a Claude API beta enabled by `resumption-2026-10-08`, this choice is made through the `messages` field of the retry.